The inventory script at a dairy cooperative guesses what each stored secret is from its first characters. It tags everything starting with `sk-ant-api01-` as "events and chats only", and the developer wonders whether that label is always right.

It isn't. On Claude Platform, `sk-ant-api01-` identifies an Enterprise Admin API key, and the key holds whichever scopes were selected when it was created. The name Compliance Access Key applies to such a key when it holds only Compliance API scopes, for example `read:compliance_activities` or `read:compliance_user_data`. The prefix therefore shows the key's type without listing its permissions.

The script can safely label these secrets "Enterprise Admin API key". For a Compliance Access Key, the developer reads the real permissions from the **Scopes** column in the **Keys** section of claude.ai's API settings page (**API** under **Organization settings**).